"Custom UI regressions" is the third category in the macOS Meeting SDK troubleshooting guide of the Zoom plugin, a Claude plugin in the anthropics/knowledge-work-plugins GitHub repository. The guide recommends verifying that the default UI still works, which isolates issues in the custom layer. After SDK upgrades, it also recommends re-checking rendering dependencies and feature-controller dependencies.